**Q: I'm new to this. What information does the agent have to work with in the agent-sdk-workshop's Account Intelligence breakout? Am I supposed to bring real customer records?**

The breakout runs on mock data that is part of the scenario, covering four accounts with upcoming renewals. There are three kinds of material:

- **Account details** for each customer.
- **Recent interaction history**, made up of QBR (quarterly business review) notes and support touchpoints.
- **A sales playbook knowledge base (KB)** covering churn signals, upsell triggers and competitive displacement.

The agent, which briefs an account executive before a renewal call, does its best work by combining them. For account A-2201, it has to find a note in the interaction history and check it against the churn-signals playbook to see the risk.